Before concluding that a tile of the beta Access Transparency transparency log does not exist, check whether you requested its partial form. After a tile fills, the Compliance API can stop serving the earlier `.p/{width}` version while the full tile is available, and the client has to request the full one itself. Standard tlog-tiles clients make this fallback as the specification directs. The status in this situation is `404`, the same code returned for a position that the tree has not yet reached.